Four upload routes for custom Agent Skills split evenly in a Claude Enterprise organization. Uploads in claude.ai and uploads in Claude Cowork can be scanned, provided the organization has turned the option on. Uploads through the Skills API and uploads through the Claude Console fall outside the scan even when it is enabled. The route a Skill takes, and not only the organization's setting, determines coverage under this feature, which is called Skill content scanning.